**I assume I need duplicate rules for `Acme-Private` and `acme-private` when filtering an MCP tool's parameter in Claude Code. Is there a shortcut?**

No duplicates are needed. For a deny or ask rule on an MCP tool's parameter, Claude Code ignores letter case in both the parameter's name and its value. Take this deny rule for a server named `github`:

```
mcp__github__create_pull_request(repo:acme-private*)
```

It blocks a call whose `repo` starts with `acme-private`, and it also blocks one whose value starts with `Acme-Private` or `ACME-PRIVATE`. Writing the parameter name as `Repo` in the rule would still match `repo`. A deny rule blocks the call, while an ask rule shows you a permission prompt, and the case handling is the same for both. These rules require Claude Code v2.1.352 or later in settings files.